While tidying up old teams in her company's Claude organization, an operations manager named Lena wonders whether anyone still opens a particular group, and her only evidence so far is hearsay. The Compliance API activity feed, served by the Claude API at `GET /v1/compliance/activities`, records a `group_viewed` activity when a group is viewed.

```
GET /v1/compliance/activities?activity_types[]=group_viewed
```

In each returned activity, `group_id` is the tagged ID of the viewed group, so Lena keeps the entries whose `group_id` matches the group she cares about. The `actor` field and the optional `created_at` field come with each entry. A page can hold fewer than `limit` activities while `has_more` is `true`, so she keeps paging until `has_more` is `false` before drawing a conclusion.